Veto power over Model Context Protocol (MCP) specification changes should not collect in a group that was never elected to approve them. For this reason the conformance maintainers do not rule on whether a SEP has enough test coverage to become `Final`. The sponsor confirms completeness by looking over the traceability file, where every normative requirement has a row holding a check or an exclusion, and needs no review of test code to do so. This division of duties was set in SEP-2484 (created 2026-03-27).